Claude calls from a campsite-booking assistant are failing, and the developer has already flipped the encryption key off and on twice. The key shows as enabled, yet the Messages API keeps answering with a 503 and the code `cmek_key_unreachable`.

Toggling the key addresses the wrong problem. The workspace on Claude Platform relies on a customer-managed key (CMEK), one the company keeps in its own key management service so that Anthropic encrypts data with it (available through Enterprise Frontier Safeguards, in beta, or Enterprise Data Controls). This code says that the service itself can't be reached, and the remedy is to restore access to it.

Until the service is reachable, Anthropic can't decrypt what the key protects once the key has stopped working. What's already stored stays unchanged, and the Messages API requests that got this error can be retried.